The Dynatrace Remote MCP Server is the option that the Claude marketplace listing of the deprecated Dynatrace MCP Server recommends for agent-to-agent use cases. Atlassian Rovo and GitHub Coding Agent are the two examples given, and the list is not closed. The listing links to https://www.dynatrace.com/hub/detail/dynatrace-mcp-server/ for it. Local development gets a different recommendation, which is Dynatrace-for-AI + dtctl.